**Attaching a user profile to a workspace: rules and exit cost**

An attached user profile binds a Claude Platform workspace to one end customer's `uprof_` ID. You create the attachment by setting `user_profile_id` in Create Workspace or Update Workspace. From then on, each inference request through the workspace has to carry that exact ID, and the API rejects requests with another ID or with none. Getting rid of the user profile later is costly: it can be deleted only after the workspace is archived, and archiving can't be reversed.